**Q: In my terminal, Claude Code shows diagnostics after it edits my Rust files. I opened the same project in a cloud session and there's nothing. Did I break something?**

You didn't break anything. Diagnostics after edits come from a code intelligence plugin, such as `rust-analyzer-lsp` for Rust, which connects Claude Code to a language server through the Language Server Protocol (LSP). These plugins work in terminal sessions. In a cloud session, Claude Code doesn't start plugin language servers, so Claude receives no diagnostics and has no code navigation there.

When you want Claude to see type errors after its edits and look up definitions by symbol, run the work in a terminal session where both the plugin and its language server binary are installed.